**Q: I was expecting one fixed list of permission verbs, but the organization-level rows I get from the Anthropic Terraform provider look quite different from each other. What can they contain?**

In the `anthropic_beta_rbac_role_permissions` data source, which lists an RBAC role's permissions in the public beta `anthropics/anthropic` provider, the vocabulary of `action` follows the resource that the permission applies to. For a grant whose resource is `organization`, the `action` is one of three things:

- a product-feature entitlement, for example `chat`
- an admin-panel permission entitlement, whose name matches `permission_*`
- a blanket capability-access mode, either `capability_access_all` or `capability_access_all_ga`

Grants on connector resources use a separate set of actions: `use`, `always_allow`, `grant`, `interactive` and `managed`, depending on the kind of connector resource.